**The Brightcove plugin for Claude**

Claude's marketplace lists a Brightcove plugin for managing Brightcove videos, players, live streams, analytics and more from Claude. The listing calls Brightcove "a leading video platform for hosting, managing, and delivering video."

The component behind the plugin is the Brightcove MCP server. It links Claude to a user's Brightcove account, and once that link exists the user can work with their video content in plain language.

One group of capabilities concerns the video library. A user can search for videos, playlists, folders, labels and custom fields, and can create and update each of them. The server also starts ingests and monitors them, and it manages captions, audio tracks and metadata. An editor could, for instance, ask Claude to find a set of videos, build a playlist from them and update their labels.

A second group concerns playback and delivery. Here the Brightcove MCP server manages three kinds of settings: playback authorization, playback rights and delivery rules. Cloud Playout channels and SSAI ad configurations can be managed through it too.

Four further parts of Brightcove are named in the listing as things a user can work with from Claude: Gallery, Interactivity, Audience and Social. The plugin's scope therefore runs from organizing individual videos to controlling how they are played and delivered.